AdisInsight, a pharmaceutical intelligence connector for Claude powered by Springer Nature, lets users search and explore drug pipelines, that is, the drugs in development. Its marketplace listing names four ways to search: by developer, by therapeutic area, by development phase and by mechanism of action. Alongside those four, the listing says that searches can use 40+ parameters.